A remote host that caps SSH sessions per connection too tightly can stop Claude Desktop from setting up an SSH remote session. The cap is the `MaxSessions` setting in the host's `sshd_config`. Lifting it to a value such as OpenSSH's default of 10, followed by a reload of the SSH server, clears the failure. For a host whose cap cannot change, the alternative is the device's own OpenSSH client. Claude Desktop labels this failure `[SESSION_LIMIT]`, with the wording `<host> allows too few SSH sessions per connection`.